`queued_turn_count` is a field on `SDKResultMessage` in the TypeScript Agent SDK, available in v0.3.242 or later. It holds the number of messages you sent with `origin: { kind: "human" }` that were still waiting in the command queue when Claude Code produced the result. A value of `0` does not guarantee that the session has no further turn coming. Claude Code leaves two things out of the count: messages you sent without that `origin`, and task notifications.